**Q: If I leave the state out of my question, I believe the CoCounsel Legal research skill is supposed to ask me which one. True?**

True. Framing the query is the first step of the `cocounsel-legal:deep-research` workflow, and it says that when no jurisdictions are mentioned, Claude should ask the user which jurisdiction(s) to use. When the user does name them, Claude uses up to three. The same step tells Claude to extract the legal research question from the user's query and state it in clear, natural language. This framing happens before the step that starts the Westlaw Deep Research run.